# Questions and answers: the Claude Desktop baseline keys

The answers cover MDM keys (names for plist or registry deployment) in the Claude Desktop baseline managed configuration, which was listed under v1.3036.0 (2026-04-16).

**How did an administrator limit token use?**
With a pair of integers. `inferenceTokenWindowHours` defined the token cap window, and `inferenceMaxTokensPerWindow` defined the maximum tokens within a window.

**Which keys covered a credential helper?**
The helper script went in the string `inferenceCredentialHelper`, and its TTL (time to live) went in the integer `inferenceCredentialHelperTtlSec`.

**What was available for Vertex AI?**
Seven strings were listed. Three covered OAuth: `inferenceVertexOAuthClientId`, `inferenceVertexOAuthClientSecret` and `inferenceVertexOAuthScopes`. The others were `inferenceVertexCredentialsFile` for the GCP credentials file path, `inferenceVertexProjectId`, `inferenceVertexRegion` and `inferenceVertexBaseUrl`.

**How were user-added and managed MCP servers told apart?**
Servers that users add were allowed by the boolean `isLocalDevMcpEnabled`. Managed MCP (Model Context Protocol) servers went in the array `managedMcpServers`.

**Which keys covered tools, folders, hosts and the Claude Code tab?**
`disabledBuiltinTools` listed disabled built-in tools, `allowedWorkspaceFolders` listed allowed workspace folders as strings or objects, and `coworkEgressAllowedHosts` listed allowed egress hosts. The boolean `isClaudeCodeForDesktopEnabled` allowed the Claude Code tab.

**Where did OpenTelemetry export and telemetry blocking live?**
The exporter used `otlpEndpoint` (a string, the collector endpoint), `otlpProtocol` (an enum) and `otlpHeaders` (an object). Blocking used three booleans: `disableEssentialTelemetry` for essential telemetry, `disableNonessentialTelemetry` for nonessential telemetry and `disableNonessentialServices` for nonessential services.